# Eligibility lists in the Claude API

An eligibility list in the Claude API names the organizations that Anthropic has determined meet the definition in one of its policies. The list is published in versions, and the API represents one version as a `BetaEligibilityList` object.

Three properties hold for every version. It is complete, so it carries the whole set of organizations. It is one file. It never changes after it exists, so a version read today is the same version when it is read again later.

A version is read with the beta Get Eligibility List endpoint, `GET /v1/user_profiles/eligibility_lists/{eligibility_list_id}`. Each call reads a single version. Access is restricted: only platforms that Anthropic has approved for this purpose can call the endpoint.

When the call succeeds, the API answers with status 200 and the `BetaEligibilityList` object. An example response looks like this:

```json
{
  "id": "elst_011CZkZEw1jJdr7oATSiWoB2",
  "created_at": "2026-11-20T17:00:00Z",
  "file": {
    "sha256": "9f86d081884c7d659a2feaa0c55ad015a3bf4f1b2b0b822cd15d6c15b0f00a08",
    "size_bytes": 5641440
  },
  "policy": "efs_edc_20261119",
  "type": "eligibility_list"
}
```

Five top-level fields appear in this example. The `id` identifies the version and begins with `elst_`. The `created_at` field is a timestamp, here `"2026-11-20T17:00:00Z"`. The `policy` field holds `"efs_edc_20261119"`, and `type` is `"eligibility_list"`. The remaining field, `file`, is a nested object rather than a plain value. It describes the version's one file with two entries: `sha256`, a hash, and `size_bytes`, a size, which is 5641440 in this example. The organizations themselves are not listed in the example response, which shows only this description of the file.